An event-planning agent checks venues, caterers and calendars through tools. Its designer wants a status feed that tells customers what is happening, without showing the model's deliberation. The agent runs on Claude Opus 5.6 (`claude-opus-5-6`).

The fit is the beta `"updates"` value for the `display` field of `thinking`. It returns a summary of each progress update, which is any text between tool calls longer than a sentence or two, and it keeps reasoning hidden. In the Messages API request body:

```json
"thinking": { "type": "adaptive", "display": "updates" }
```

The request also needs the `thinking-display-updates-2026-08-18` beta header.

Neither alternative matches the goal on Claude Opus 5.6. The default leaves `thinking` blocks empty, hiding progress updates as well as reasoning. The value `"summarized"` mixes reasoning summaries in with the progress summaries.